**Before and after: a script that watches directory sync**

Suppose an IT administrator wants a Python script that prints the state of directory sync (SCIM) from the Compliance API's Security posture results, which evaluate an organization's security controls. The first plan has three parts: add a query parameter to fetch only that control, find it by the name "Directory sync (SCIM)", and report "turned on" when `rating` is `passed`. Each part has a flaw.

Fetching one control is not possible. The endpoint `/v1/compliance/organizations/{organization_id}/security_posture` returns 400 for any query parameter and offers no per-control or summary subresource. The script has to take the whole `controls` array, which is never empty, and search it locally.

Matching on the name is fragile, since `display_name` is English display text and its wording can change. The control's `id`, here `directory_sync_enabled`, is permanent and identical across organizations.

Equating `passed` with "turned on" is wrong too. `rating` is the result, and it follows from `status`, which holds the reason. This control can be rated `passed` with `current_value` "Off" and `desired_state` "On" when its status is `failed_check_accepted_risk`: the automatic check fails, and an accepted risk is in effect.

The revised logic, where `posture` is the parsed JSON response:

```python
control = next(
    (c for c in posture["controls"] if c["id"] == "directory_sync_enabled"),
    None,
)
if control is None:
    print("Control not in this response")
else:
    print(control["display_name"], control["rating"], control["status"])
```

Printing `status` beside `rating` lets the administrator tell a met recommendation from an accepted risk.